**`max_iterations` on a Managed Agents outcome**

`max_iterations` is a field of the `user.define_outcome` event in Managed Agents, the beta session API on Claude Platform. An outcome describes what the agent should produce, and this field sets how many evaluate-then-revise cycles run before giving up on it. The default is 3 and the maximum is 20. In events returned by List Events (`GET /v1/sessions/{session_id}/events`), the value is an int32 number or null. This abridged event shows an outcome allowed five cycles:

```json
{
  "type": "user.define_outcome",
  "outcome_id": "outc_...",
  "max_iterations": 5
}
```